`available` is a `comments_status` value in the schema of the Compliance API's Security posture endpoint (`GET /v1/compliance/organizations/{organization_id}/security_posture`). It means that comments were read, so a `null` `comment` indicates that the attestation has none or that it was saved moments ago. The endpoint returns no comments, though: each `comment` is `null`, and `comments_status` is either `not_enabled` or `not_permitted`. The Security posture page may still display a comment on the same attestation.